**Getting a required integer parameter from a Go field**

Suppose a tool's `input_schema`, the JSON schema of its arguments, should contain `"a": {"type": "integer", "description": "First number"}` with `"a"` listed under `required`. In the Claude Go SDK's beta tool runner, that output is generated from the struct that the tool's handler function accepts. Declare the field as an `int`, name it with `json:"a"`, and supply the remaining details through the tag `jsonschema:"required,description=First number"`.

```go
type CalculateSumInput struct {
	A int `json:"a" jsonschema:"required,description=First number"`
}
```